# Recipe: a feature gate for async tools in a multi-model service

A service that routes Claude Messages API requests across models and clouds can decide per tool whether to answer async. An async call receives more than one result, whereas an ordinary call receives just one. During the gap, a supported model such as Claude Haiku 5.5 can call other tools, update the user, and take the user's next message.

This Python gate is application code:

```python
ASYNC_MODELS = {
    "claude-haiku-5-5",
    "claude-sonnet-5", "claude-sonnet-5-5", "claude-sonnet-5-6",
    "claude-opus-4-8", "claude-opus-5", "claude-opus-5-5", "claude-opus-5-6",
    "claude-mythos-5", "claude-mythos-5-1", "claude-mythos-5-2",
    "claude-fable-5", "claude-fable-5-1", "claude-fable-5-2",
}

def answer_async(model, tool_takes_minutes):
    return model in ASYNC_MODELS and tool_takes_minutes
```

**The duration check.** Builds, test runs and jobs on other systems pass it. A tool that comes back within seconds should get an ordinary result, since a delayed one usually means paying for an extra request and response.

**What the gate still lacks.** The set holds every supporting model, but individual platforms offer subsets, so a production version needs one set per platform. Claude Mythos 5.1, for instance, has async tools on Amazon Bedrock and not on Claude Platform on AWS.

**Routes to cover.** The feature is stable on the Claude API, Amazon Bedrock, Amazon Bedrock (bedrock-runtime), Claude Platform on AWS, Claude Models on Google Cloud (Google managed as well as Anthropic managed), and Microsoft Foundry. On bedrock-runtime, return `False` for Converse requests and for AWS GovCloud; InvokeModel is the only supported path there.